**Q: Claude Messages API: which geographies can I pick for inference, and what's the default?**

You have two choices, set through the `inference_geo` parameter, which can be added to any `POST /v1/messages` call on Claude 4.6 and later models.

- `"global"` is the default value. Inference may run in any available geography, for optimal performance and availability.
- `"us"` confines inference to US-based infrastructure.

The parameter applies to the one request that carries it, so two calls from the same application can use different values as long as the workspace allows both. If you omit it, the request falls back to the workspace's `default_inference_geo` setting.